**Session management functions as file operations**

`list_sessions()`, `get_session_messages()`, `rename_session()`, `tag_session()` and `fork_session()` are the Python names of the Claude Agent SDK's session management functions, which landed in `claude-agent-sdk` v0.1.51. All five are pure file operations on `~/.claude/projects/`, the directory that holds session transcripts. They work whether or not the agent subprocess is running. They also see the same transcripts that the Claude Code CLI writes, so sessions from the CLI can be listed, read, renamed, tagged and forked along with those produced by `query()`.